**Lab exercise: a hand-written refusal retry on Microsoft Foundry**

*Goal.* Write a PHP function that sends a prompt to Claude through `Foundry\Client`, tries a second model if the first refuses, and reports the type of any API error.

*Background.* The Anthropic PHP SDK ships `RefusalFallbackMiddleware`, which retries refused `->beta->messages` calls. It cannot do this job here: through at least SDK 1.22.0, `Foundry\Client` has no `->beta`, and neither does `MantleClient` for Amazon Bedrock. On both clients the retry is the developer's to write.

*Solution.*

```php
function ask($client, string $primary, string $fallback, string $prompt) {
    $messages = [['role' => 'user', 'content' => $prompt]];
    try {
        $message = $client->messages->create(
            model: $primary, maxTokens: 16000, messages: $messages,
        );
        if ($message->stopReason === 'refusal') {
            echo "Refused: " . $message->stopDetails?->explanation . "\n";
            $message = $client->messages->create(
                model: $fallback, maxTokens: 16000, messages: $messages,
            );
        }
        return $message;
    } catch (\Anthropic\Core\Exceptions\APIStatusException $e) {
        echo $e->type?->value;
        return null;
    }
}
```

*Discussion.* The refusal is detected on the returned message. With a `stopReason` of `'refusal'`, the response includes the structured `stopDetails` object, whose `category` and `explanation` properties describe what happened; the function prints the explanation before retrying.

Errors take a separate path through the `catch` block. `APIStatusException` offers a `->type` property meant for classifying errors programmatically, and the nullsafe expression `$e->type?->value` produces strings such as `"overloaded_error"` or `"rate_limit_error"`. Both requests sit inside the `try`, so an error on either one is caught.

*Extension.* Check `stopReason` on the second message as well, and print its `category`, which may be null, if it was also refused.